**Q: Setting up Claude Desktop for AWS and Google Cloud workspaces. Where do the region, workspace ID, key and project go? Some of our machines have no MDM.**

Claude Desktop v19.9903.0 (2026-12-10) added five string keys for MDM (device management through plist or registry deployment):

- `inferenceAnthropicAwsRegion`: workspace region
- `inferenceAnthropicAwsWorkspaceId`: workspace ID
- `inferenceAnthropicAwsApiKey`: AWS API key
- `inferenceAnthropicGoogleCloudProjectId`: Google Cloud project ID
- `inferenceAnthropicGoogleCloudWorkspaceId`: Claude workspace ID

Machines without MDM use JSON configuration, either a local file or Bootstrap remote configuration. There the settings sit under `inference`, with shorter names:

```json
{
  "inference": {
    "region": "<string>",
    "workspace": "<string>",
    "credential": {
      "apiKey": "<string>"
    },
    "projectId": "<string>"
  }
}
```

The API key is nested inside `credential`, while `region`, `workspace` and `projectId` are direct children of `inference`.